Claude Science (beta) in Cowork, for Team or Enterprise organizations without **Chat and Cowork unified**, handles four features exactly as it does for organizations with zero data retention for Claude Code: research sites, SSH, the Reviewer, and interactive viewers. An Owner enables research sites through **Allow network egress** and **Science sites**, after which Claude can send those sites data that some can pass on. SSH machines are added under **Remote compute** in the desktop app. The Reviewer needs desktop app version 19.56994.0 or later, auto-review doesn't run, and interactive viewers work.